# Comparison: Two Schema-Carrying Objects and Two MCP Config Objects

Some objects in the Claude Platform's beta Messages API resemble one another closely. This page sets two such pairs side by side.

## `BetaJSONOutputFormat` and `BetaMCPTool`

Both objects contain a schema typed as `map[unknown]`, yet the field names and purposes differ.

| | `BetaJSONOutputFormat` | `BetaMCPTool` |
|---|---|---|
| Schema field | `schema` | `input_schema` |
| What the schema is | The JSON schema of the format | The tool's input schema |
| Fixed `type` value | `"json_schema"` | No `type` field listed |
| Other fields | None | `name` (string), `description` (optional string) |

`BetaJSONOutputFormat` therefore has just two fields, `type` and `schema`. `BetaMCPTool` records a tool as its MCP server lists it, so `name` is the name the tool goes by on that server. A sibling type, `BetaMCPToolParam`, is described in identical terms: a tool's name on the server, its description and its input schema.

## `BetaMCPToolConfig` and `BetaMCPToolDefaultConfig`

The second pair shares a shape and differs in scope. `BetaMCPToolConfig` applies to a specific tool within an MCP toolset, whereas `BetaMCPToolDefaultConfig` supplies the default configuration for the toolset's tools. Each has two booleans, `enabled` and `defer_loading`, and both booleans are optional in both objects. The following JSON fits either type:

```json
{"enabled": true, "defer_loading": false}
```

Because the fields match, the shape alone does not reveal which type an object is. The difference lies in whether it configures one tool or sets the defaults.